**Experimenting with a prompt without wrecking the good one**

*Version 3 of our Claude Managed Agents agent works nicely, and a colleague wants to try a bolder system prompt. I'm nervous. Should I copy the current config somewhere safe before she runs the update?*

The update will not alter version 3. Every agent version is immutable: an update that changes something, such as the system prompt, yields a new version, and the earlier one stays exactly as it was. In the Anthropic Go SDK, her call to `client.Beta.Agents.Update` returns the agent with its new `Version` number. A session that needs a specific version can name it in the `Agent` field of `anthropic.BetaSessionNewParams`:

```go
Agent: anthropic.BetaSessionNewParamsAgentUnion{
    OfBetaManagedAgentsAgent: &anthropic.BetaManagedAgentsAgentParams{
        ID:      agent.ID,
        Version: anthropic.Int(3),
    },
},
```

Go SDK 2.16.0 and earlier call that variant `OfBetaManagedAgentsAgents`.